**Q: Our agent unlocks an extra tool once a user reaches checkout. How do I add it to a running message thread, and are there side effects?**

You can't alter `tools` or `system` on an existing Messages API message thread (beta). Begin a new one instead: a create request containing the full conversation and the updated values.

The side effect concerns earlier reasoning. On Claude Fable 5.2, Claude Mythos 5.2, Claude Fable 5.1, Claude Mythos 5.1, Claude Opus 5.6, Claude Opus 5.5, Claude Sonnet 5.6, Claude Sonnet 5.5 and Claude Haiku 5.5, changing `system` or `tools` makes the `thinking` and `redacted_thinking` blocks already in the conversation invalid, and the create request can come back as a 400. Removing all of those blocks from the history you send prevents the error.